# Reference card: wording worth reusing in an Agent Skill

An Agent Skill is a set of instructions, centered on `SKILL.md`, that Claude reads when a task calls for it. Each entry pairs a piece of wording with the job it performs.

**"Draft your content following the guidelines in STYLE_GUIDE.md"**
This line names the reference document for a Skill that has no code. In the review that follows, the document serves as the validator: Claude reads it and compares the draft against it, with no script involved.

**"Here is a sensible default format, but use your best judgment based on the analysis"**
Use this to introduce a template that Claude may adapt. Pair it with loose placeholders such as "[Overview]", "[Adapt sections based on what you discover]" and "[Tailor to the specific context]", and close by allowing sections to be adjusted for the analysis type.

**"Follow this style: type(scope): brief description, then detailed explanation."**
An example commit-message Skill ends with this rule after showing three input/output pairs. One pair takes the input "Fixed bug where dates displayed incorrectly in reports" and yields:

```
fix(reports): correct date formatting in timezone conversion

Use UTC timestamps consistently across report generation
```

**"Old patterns"**
This heading holds deprecated approaches, so history stays available without cluttering the main content:

```markdown
## Old patterns

<details>
<summary>Legacy v1 API (deprecated 2025-08)</summary>

The v1 API used: `api.example.com/v1/messages`

This endpoint is no longer supported.
</details>
```